IP rules differ by jurisdiction in ways that change the outcome, so a clause review needs to record the governing law and the doctrines that it affects. Moral rights, work-for-hire, implied license and patent indemnity exclusions are the four to flag. The review should also report how the user's practice profile (the configuration file describing their practice) rates the jurisdiction: standard, escalate or never. In Anthropic's claude-for-legal repository, this is the jurisdiction note, Step 5 of the `/ip-clause-review` skill.